# Requirements Triage: Four Feature Requests for an App That Uses Web Fetch

A study-notes app calls `claude-opus-5-6` through the Messages API with the web fetch tool, a stable feature that reads live content from specific URLs. Its backlog holds four requests.

**"Summarize an article whose link I paste." Accept.** A URL in a user message is fetchable. Claude determines from the prompt and the available URLs that a fetch is called for, the API retrieves the full text, and Claude analyzes it and answers, optionally with citations.

**"Do the same for a PDF paper." Accept.** The API returns the PDF as base64-encoded data and processes it like a directly attached PDF document.

**"Let Claude guess the address of the next chapter and open it." Reject as written.** A URL that appears only in Claude's own output cannot be fetched. It must first appear in a user message, a client-side tool result (unless `url_sources` excludes those), or a previous web search or web fetch result. If fetching chapter one returned a link to chapter two, that link qualifies.

**"Fill in the course catalog's search form and read the JavaScript-rendered results." Redirect.** Web fetch currently does not support sites dynamically rendered with JavaScript. Rendering, clicking and form filling point to the browser use tool, a client tool: the app drives the browser itself and returns page text or screenshots to Claude as tool results.

**Condition on the accepted items.** The URL restriction lowers data exfiltration risk but leaves some in place. That risk arises when Claude handles untrusted input alongside sensitive data, so web fetch should be used only in trusted environments or with non-sensitive data.